A physiotherapist opening her own practice needs a website. She has never used a site builder, has no time for a course, and does not want to be handed a folder of code that she must then keep running.

The Webflow listing on the Claude marketplace speaks to newcomers in her position. It says, "You do not need to learn the product first." It also says that what the agent builds is a real website with production hosting and a content management system behind it, "not a code export you are then responsible for maintaining." With Webflow MCP connecting Claude to Webflow, she describes what she wants in plain language and the agent builds it in Webflow. The visual editor is available whenever she wants to take over by hand.